**My claude.ai organization allows cloud sessions, I'm sure of it. Why does Claude Code say my organization's policy disables them and mention `ANTHROPIC_API_KEY`?**

Claude Code may have checked a different organization from the one you have in mind. Look at the full text:

```text
Cloud sessions are disabled by your organization's policy. This session is using ANTHROPIC_API_KEY, so Claude Code checked the policy for the organization that key belongs to. Cloud sessions use your claude.ai login.
```

When the denial names a credential your session is using and closes with `Cloud sessions use your claude.ai login.`, the cloud-session policy that Claude Code checked is the one from the organization that issued that credential. The key's organization isn't necessarily the organization your claude.ai login belongs to, so the denial may reflect the key's organization only.